**Q: I've got process docs and a report my boss loved. When I build a Claude plugin, do I need to sort out which part each thing belongs in?**

Claude does that mapping for you. Share your existing documents and any deliverables you've been happy with, and Claude assigns them to the relevant parts of the plugin. As a framework, your knowledge, judgment calls and repeatable tasks become skills, while your data sources become connectors, the links between Claude and your tools.

That report is worth showing. Upload it, or point Claude to it in a connected drive, and Claude picks up its structure, emphasis and formatting directly from the example. Plugins are available on all paid Claude plans.